# Implementation notes: message threads from Rust

Rust developers get half of the SDK support for message threads, the Messages API beta that holds a conversation on the server briefly so each turn uploads only what is new. The Anthropic Rust SDK exposes the `thread` request parameter, but it ships no thread helper, so your code decides what each request contains. Every request needs the beta header `message-threads-2026-08-12`.

**First turn.** The create request carries the full `messages`, plus `system` and `tools` and whatever `cache_control` you attach to those two:

```json
{
  "model": "claude-opus-5-6",
  "max_tokens": 16000,
  "system": "You review shell scripts.",
  "messages": [{"role": "user", "content": "What does set -e do?"}],
  "thread": {"type": "create"}
}
```

**Later turns.** A continue request drops `system` and `tools` entirely. Sending either, even as `null`, returns a 400, so check that your serializer skips them.

```json
{
  "model": "claude-opus-5-6",
  "max_tokens": 2000,
  "messages": [{"role": "user", "content": "Give a one-line summary."}],
  "thread": {"type": "continue", "previous_message_id": "<previous response id>"}
}
```

The smaller `max_tokens` is legal. That field, `stop_sequences`, `stream`, `metadata` and `service_tier` may differ from turn to turn, as may other fields that are neither create-only nor fixed for the thread's life (`model`, repeated unchanged above, is a fixed one). `fallbacks` is an edge case outside that general rule.

**What must be resent.** Do not strip `mcp_servers` or `container` along with `system` and `tools`. A thread retains no MCP server URLs, no MCP tokens and no container `id`, so each request that uses an MCP server or a container has to include the matching field again.